**Is my Sonnet or Haiku model covered for advisor use on Google Cloud?**

A team that runs Claude Sonnet 4.6 or Claude Haiku 4.5 on Claude Models on Google Cloud (Anthropic managed) will find both supported, and so will a team on the newer Claude Sonnet 5, Claude Sonnet 5.5, Claude Sonnet 5.6 or Claude Haiku 5.5. Those six are all the Sonnet and Haiku models listed there for mid-generation guidance between an executor model and an advisor model. The feature is the advisor tool, offered on that platform in beta through the Messages API.